**Additions to the browser SDK's SSE transport in version 0.3.267**

Browser apps that use the server-sent events (SSE) transport of the TypeScript Claude Agent SDK gained three options and two functions in version 0.3.267. The options are named `onDeliveryUpdate`, `onCatchUpTruncated` and `fromSequenceNum`. One function takes only the query and is called as `getSseLastSequenceNum(query)`; the other takes the query and a message and is called as `getCcrEvent(query, message)`.